**Worked example: replaying an expense report workflow with new values**

Anthropic's May 13, 2026 article "Best practices for computer and browser use with Claude" uses a made-up workflow, "Submit Expense Report", to show how a recorded demonstration is reused. The recording has five steps: navigating to the expense form, clicking the expense type dropdown, choosing "Travel", entering 150.00 as the amount, and clicking Submit.

Later a user says "Submit my expense report for the team lunch ($85.50)". The playback service now builds the prompt, which Anthropic considers the most important piece of the pattern. It combines the user's intent, a context block that explains the demonstration format and how to adapt when the live UI differs, and all five annotated screenshots.

In code, the message opens with two text blocks: the user's prompt and the context block, which the helper `generate_playback_context` produces from the steps. Each step that has a screenshot then adds a text label and a base64 JPEG image block.

```python
import anthropic

client = anthropic.Anthropic()

content = [
    {"type": "text", "text": user_prompt},
    {"type": "text", "text": generate_playback_context(workflow.steps)},
]

for i, step in enumerate(workflow.steps):
    if step.screenshot:
        content.append({"type": "text", "text": f"[Step {i+1}: {step.description}]"})
        content.append({
            "type": "image",
            "source": {"type": "base64", "media_type": "image/jpeg", "data": step.screenshot},
        })

response = client.beta.messages.create(
    model="claude-sonnet-4-6",
    max_tokens=4096,
    betas=["computer-use-2025-11-24"],
    messages=[{"role": "user", "content": content}],
    tools=[{
        "type": "computer_20251124",
        "name": "computer",
        "display_width_px": 1280,
        "display_height_px": 720,
    }],
)
```

According to Anthropic, the model, here Claude Sonnet 4.6, sees where to click and what sequence to follow, and adapts the amounts and descriptions to match the current task. If a workflow is too long for this to be practical because of its input token count, Anthropic advises compacting it before using it as an example.